**Our Slack thread runs on a different model, so why does Claude Tag care about Opus 5 when I ask it to use my own connector?**

The thread's model isn't what matters here. In Claude Tag, which is Claude working in Slack, any channel task that uses your personal connectors (the ones on your own claude.ai account) needs Claude Opus 5 turned on for your organization. That holds whichever model your thread runs on. The reason is that Claude uses Claude Opus 5 for the checks it runs on those tasks. So a thread on some other model still depends on Claude Opus 5 being turned on for the organization as soon as a request needs one of your personal connectors.